Tomás, a junior associate, has been handed a case brought by buyers injured by a defective appliance and is unsure how to classify it when he opens the file.

His firm works with the litigation-legal plugin in Anthropic's claude-for-legal GitHub repository. Its `matter-workspace` skill asks for a matter type during the intake interview that runs when a new matter is created with `/litigation-legal:matter-workspace new <slug>`, where the slug is the matter's short name. The skill tells Claude to read the plugin's practice profile for typical categories, and for litigation-legal it lists seven: contract dispute, employment, IP, regulatory / investigation, product liability, class action and other.

Product liability is the natural fit for his case, and class action is available if the buyers are suing as a class. A matter that fits none of the named categories goes under other.